Local redirect URIs let a desktop or CLI app receive the callback from signing in with Claude (beta) on `localhost`, `127.0.0.1` or `[::1]`. Apps of either client type can use them. Registering an asterisk as the port makes any port acceptable:

```
http://localhost:*/callback
```

The authorization request then carries the real port number in its `redirect_uri` parameter.